# Questions and answers: exceptions in Claude Code context loading

**Does Claude read every CLAUDE.md in a repository at the start?**
No. CLAUDE.md files, which hold persistent instructions, are read from the working directory and its parent directories. Those nested under the working directory are discovered as Claude works with files there. A nested file that is over its per-file size limit is delivered only in part: Claude gets the start of it.

**Are skills always loaded on demand?**
Not inside subagents, which are agents that work in context isolated from the main session. Skills named in a subagent's `skills` field have their full content loaded when the subagent launches. Leaving a skill off that list does not hide it, because subagents can find and invoke unlisted project, user, and plugin skills with the Skill tool.

**Does every subagent begin with fresh context?**
A fork does not. Claude Code gives a fork the parent's conversation up to that point, along with the parent's system prompt and tools.

**Are hooks free in context terms?**
Hooks, the actions Claude Code runs at lifecycle events, execute outside the main conversation and cost nothing by default. They use context when they return output that is added to the conversation as messages. Side effects such as linting and logging suit them well.

**What happens when an MCP server drops?**
For remote servers, Claude Code reconnects automatically. Run `/mcp` to view each server's connection status and `/context all` to see the tokens used by each loaded MCP tool. You can disconnect any server you aren't actively using.